**Questions and answers on keeping agents lean**

*The answers reflect Anthropic's guide "Building effective AI agents."*

**Why not build the sophisticated system first?**
Anthropic suggests beginning with single-purpose agents, each doing one thing well, and developing them into more sophisticated systems step by step as requirements evolve. Simple systems cost less to run because they consume fewer tokens and less compute. They are also easier to debug when something goes wrong, and their metrics tie clearly to business outcomes.

**Is there harm in using a premium model for everything?**
For simple tasks, yes. The guide calls it wasteful and adds that it is slower and more expensive at scale. Once a system handles hundreds or thousands of requests, the differences compound quickly.

**How can a simple agent grow without being rebuilt?**
Modular design is the guide's answer: capabilities should be able to change without a radical redesign of the infrastructure. It describes a composition pattern with three parts. Prompts live in centralized configuration files or libraries, tools are discrete reusable modules, and agents are defined as needed.

**How many tools should an agent receive?**
Under that pattern, an agent uses only the tools or resources needed to accomplish its assigned task.

**Does all domain expertise belong in the prompt?**
No. Agent Skills offer a structured alternative. A Skill is a modular capability package that equips an agent with specialized knowledge, workflows and tool integrations beyond its base capabilities, and the agent uses it when needed.